`BetaComplianceSettings` is the object returned by the Claude API's beta endpoint `GET /v1/organizations/compliance_settings`. Its `type` field is always `"compliance_settings"`. Its `state` field is a `BetaComplianceSettingsState`, which takes one of two forms, `BetaComplianceSettingsStateEnabled` (with `type: "enabled"`) or `BetaComplianceSettingsStateDisabled` (with `type: "disabled"`), and says whether the Compliance API is enabled for the organization. A third field, `access_transparency`, is optional and may be absent.